`APIKey`, `UserID` and `GitLab` illustrate how words should be cased in PascalCase and camelCase names in the Anthropic SDK for Ruby. The first two capitalize an initialism, which is required except at the start of a camelCase name; the third preserves the capitals of a product name that is not an initialism. Miscasing a word in a new hand-written public name, parameter or option is an Important finding. Names that override or implement an existing name are exempt, as is the same option on another client. These rules come from REVIEW.md in anthropics/anthropic-sdk-ruby.